**A mail relay without STARTTLS and self-hosted Managed Agents**

An internal mail relay that offers no STARTTLS on the configured port is a problem for a self-hosted Claude Managed Agents server that sends risk detection email. If the relay offers STARTTLS on another port, move to that port. If it offers it nowhere, pick a mail server that does. You can recognize this case by the text `the server does not offer the upgrade`, found in the server log or in `check-mail` output. The fix ends with restarting the server.